**Q: Which action values can show up when an Anthropic RBAC role's permission applies to the whole organization?**

An `organization` grant in the `anthropic_rbac_role_permissions` data source of the Anthropic Terraform provider (public beta) carries one of three sorts of `action`, the string that says what the permission grants.

The first is a product-feature entitlement, for example `chat`. The second is an admin-panel permission entitlement, whose name matches the pattern `permission_*`. The third is a blanket capability-access mode, which covers a set of product-feature entitlements in a single row. There are two such modes, `capability_access_all` and `capability_access_all_ga`, and neither of them grants model-access entitlements.